A dairy cooperative wants Claude to read milk-collection schedules from its own MCP server, but the link never comes up. The developer has started writing a shell script that pings hosts and probes ports one at a time.

A Claude Enterprise MCP tunnel already ships with a diagnostic for this. When the tunnel client never connects, run `/tunnel-client doctor` inside the tunnel client's container first. It reports on DNS, TCP, TLS and the `local proxy`, and the failing check is the one to fix.

A clean report has two blind spots. `doctor` passes when the tunnel is at capacity, and it also passes when the tunnel client's log shows `exceeds limit 100`. If each check passes and the client still isn't connected, investigate those two causes. On a research preview tunnel, this advice applies only on release 3.0.0 or later.